After a morning on one client's vendor review, an associate at a small firm needs to move to a different client's renewal. With the ai-governance-legal plugin from Anthropic's claude-for-legal repository, he changes the active matter (the engagement folder the plugin works in) by giving its slug, the folder's short name:

```
/ai-governance-legal:matter-workspace switch zenith-renewal
```

The matter-workspace skill tells Claude to first confirm that `matters/<slug>/matter.md` exists. If it does not, Claude offers `/ai-governance-legal:matter-workspace new <slug>`. If it does, Claude edits the `Active matter:` line in the practice-level CLAUDE.md to read `Active matter: <slug>`, here `Active matter: zenith-renewal`. That line is the single source of truth for the active matter; no separate state file exists. Claude then shows the matter.md summary so the associate can confirm he is on the right matter.